**Briefing: access and limits of the InfiniteWatch MCP connector**

*What it is.* InfiniteWatch MCP is a connector in the Claude marketplace that makes InfiniteWatch data available in Claude. That data consists of customer interactions and operational context drawn from voice calls, text conversations and web sessions, and the connector exists so that users can analyze those interactions, spot trends and uncover operational risks.

*How access is controlled.* The connector relies on InfiniteWatch authentication together with organization selection. Once a user has selected an organization, the scope applies at two levels: to each connection, and to each tool call made through the connector. The stated result is that users can reach only the data that is available to them within the organization they selected. Two conditions therefore apply together: the data must belong to the selected organization, and it must be data that this user is already able to access there.

*What it can and cannot do with data.* InfiniteWatch MCP is read-only. It retrieves existing InfiniteWatch data and analyzes it. Five actions on customer interaction data fall outside its abilities:

- creating it
- modifying it
- deleting it
- performing bulk exports of it
- sending it

*What this means in practice.* A question asked through the connector can return analysis of calls, conversations and sessions that already exist in InfiniteWatch and that the user may see, while the customer interaction data itself stays unchanged.